**We run several environments and have a complicated CI/CD setup. That sounds like the situation the enterprise-style plugin layout in plugin-dev is meant for, right?**

Right. The advanced example in the plugin-structure skill of Anthropic's plugin-dev plugin, a made-up Claude Code plugin named `enterprise-devops` with MCP integration and multi-level organization, lists both of those among the cases where its pattern fits. The complete list has six items: large-scale enterprise deployments, multiple environment management, complex CI/CD workflows, integrated monitoring requirements, security-critical infrastructure, and team collaboration needs. Your multiple environments and complex CI/CD workflows account for two of the six, and the remaining four concern scale, monitoring, security and collaboration.